Before he edits the instructions that a publishing house gives Claude, Hiroshi wants to know every place in Slack where the edit would be felt.

Those instructions live in a Claude Tag Bundle, which can also hold Plugins, repositories, credentials and domains. Each attachment of a Bundle to a Slack channel or Slack workspace is a Bundle Target, and the beta Claude Tag API lists them with List Bundle Targets:

```
GET /v1/organizations/claude_tag/bundles/{bundle_id}/targets
```

The response gives the Slack channels and Slack workspaces that the Bundle is attached to, newest first by `created_at`, so recent attachments appear at the top. Hiroshi should read the list with one limit in mind. It covers only channels and workspaces that his organization owns. If the Bundle is attached to anything else, no Bundle Target exists for that attachment, and it does not appear.